A production launch schedule for Enterprise Frontier Safeguards (EFS), which is in beta, should leave room for settings that lag behind the click. Budget 2 hours before the record of Anthropic personnel access begins, once you turn on Access Transparency. Allow up to 2 hours as well when you change whether Anthropic staff review monitoring findings, the setting called Anthropic Human Review. The longest of these three waits, up to a day on a workspace with existing traffic, belongs to the customer-managed key (CMEK).